Andile maintains build servers and is writing a Python script that asks an agent about a project directory. He wants the answer to scroll into his terminal as it is written instead of appearing after a pause.

The Python Claude Agent SDK does this with partial message streaming. Setting `include_partial_messages=True` makes `query` yield `StreamEvent` objects, imported from `claude_agent_sdk.types`, which wrap raw API events. The script filters for text deltas and prints each without a newline:

```python
from claude_agent_sdk import query, ClaudeAgentOptions
from claude_agent_sdk.types import StreamEvent
import asyncio


async def stream_response():
    options = ClaudeAgentOptions(
        include_partial_messages=True,
        allowed_tools=["Bash", "Read"],
    )

    async for message in query(prompt="List the files in my project", options=options):
        if isinstance(message, StreamEvent):
            event = message.event
            if event.get("type") == "content_block_delta":
                delta = event.get("delta", {})
                if delta.get("type") == "text_delta":
                    print(delta.get("text", ""), end="", flush=True)


asyncio.run(stream_response())
```

The `end=""` argument joins the chunks together, and `flush=True` pushes each one to the screen right away.